**Q: Am I right that the mcp-builder TypeScript template sets `"type": "module"` and needs Node 18 or newer?**

Yes on both counts. The package.json template in the Node/TypeScript MCP guide of Anthropic's mcp-builder skill (anthropics/skills) sets `"type": "module"` and declares `"node": ">=18"` under `engines`. It names the package `{service}-mcp-server`, where `{service}` is replaced by the service being integrated, as in `github-mcp-server`, and it points `main` at the compiled entry file `dist/index.js`. These are the relevant fields:

```json
{
  "name": "{service}-mcp-server",
  "type": "module",
  "main": "dist/index.js",
  "engines": {
    "node": ">=18"
  }
}
```

The template belongs to the guide for v1 of `@modelcontextprotocol/sdk`, which is intended only for projects that already depend on v1.